**I work mostly in Claude Code. Is there a way to get the CMS Coverage integration there without going through the app's connector settings?**

Yes, Claude Code installs it as a plugin. Add the `anthropics/healthcare` marketplace first, then install the plugin from it:

```
/plugin marketplace add anthropics/healthcare
/plugin install cms-coverage@healthcare
```

Restart Claude Code after both commands have run. Then confirm that the server is connected:

```
/mcp
```

The integration gives Claude access to the CMS Medicare Coverage Database, covering Medicare Part B national and local coverage policies and billing articles, but not Part A inpatient coverage or Part D formularies. Connecting to the server means you agree to any applicable third-party license agreements on the data.